**Recovering a tool call's outcome from an MCP task**

When an MCP server returns a task handle in place of a final answer, the client still ends up with the same outcome that the original request would have given. Any result, including a tool result flagged `isError: true`, lands in the task's `result` field alongside `completed` status. A JSON-RPC error lands in the `error` field alongside `failed` status. The method that delivers either one is `tasks/get`, as defined in SEP-2663, the Tasks Extension proposal created 2026-04-27. Changes to the protocol after its finalization are recorded in the current specification, not in the SEP.